**A correct prefix can still lead outside the memory folder**

Imagine your application receives this request:

```json
{
  "command": "delete",
  "path": "/memories/../../secrets.env"
}
```

The prefix is the expected one, but the `../` segments can carry the operation to a file beyond `/memories`. Resolving the path to canonical form and confirming that it remains in the memory directory exposes the problem. Such a check is required for each path of each command, with no exceptions. The attack is called directory traversal, and preventing it is the developer's responsibility when implementing the client-side memory tool of the Claude API.